Diego, a freelance web developer, has a Claude Code OAuth token but no Anthropic API key. He asks whether he can still run Claude Code in a client's GitHub workflow with what he already holds.

He can. The Claude Code Base Action (`anthropics/claude-code-base-action`) has two inputs for static credentials. The `anthropic_api_key` input takes an Anthropic API key for direct Anthropic API authentication. The `claude_code_oauth_token` input takes a Claude Code OAuth token and serves as an alternative to an API key. Both are optional inputs that default to an empty string.

Diego stores his token as a GitHub secret and passes it to the step like this:

```yaml
- name: Run Claude Code with OAuth token
  uses: anthropics/claude-code-base-action@beta
  with:
    prompt: "Update dependencies"
    claude_args: '--allowedTools "Bash(git:*),Read,Glob,Grep"'
    claude_code_oauth_token: ${{ secrets.CLAUDE_CODE_OAUTH_TOKEN }}
```